**A project ended and its workspace should go away. Delete or something else? TypeScript SDK.**

Archive is the method to look at, since `client.organization.workspaces` in the Anthropic TypeScript SDK has no delete method. Three calls work on a single workspace, each with the workspace ID as the first argument:

```ts
// GET /v1/organizations/workspaces/{workspace_id}
client.organization.workspaces.retrieve(workspaceID);

// POST /v1/organizations/workspaces/{workspace_id}
client.organization.workspaces.update(workspaceID, { ...params });

// POST /v1/organizations/workspaces/{workspace_id}/archive
client.organization.workspaces.archive(workspaceID);
```

The result type is `Workspace` in all three cases. Archiving is a POST to the workspace's path with `/archive` appended. Reading with `retrieve` is a GET on the workspace's path, and changing it with `update` is a POST to that same path with a params object.